**How MCP credential error wording changed in Claude Code v2.1.273 and v2.1.274**

An expired sign-in, a refused `headersHelper` credential, a refused `Authorization` header and an HTTP 403 `insufficient_scope` refusal each have a separate message in Claude Code from v2.1.274. Earlier versions grouped them. On v2.1.273, the scope refusal was reported with the `needs you to sign in again` message. On versions older than v2.1.273, all four MCP failures produced identical text, so the message alone didn't distinguish them: `MCP server "<name>" requires re-authorization (token expired)`.